**`--type continuous` in the sample size calculator**

`--type continuous` is the setting that the clinical-trial-protocol skill (Anthropic's life-sciences repository) passes to `scripts/sample_size_calculator.py` when the primary endpoint is continuous, such as a mean change or score change. The user supplies the values for `--effect-size`, the expected mean difference between groups, and `--std-dev`, the expected standard deviation. The command also sets alpha, power, dropout, a superiority design and the output file.

```bash
python scripts/sample_size_calculator.py \
  --type continuous \
  --effect-size [user provided value] \
  --std-dev [user provided value] \
  --alpha [user provided or 0.05] \
  --power [user provided or 0.80] \
  --dropout [user provided or 0.15] \
  --design superiority \
  --output waypoints/02_sample_size_calculation.json
```